**The task budget is part of the rendered prompt**

A task budget (`task_budget`, Claude Messages API beta, header `task-budgets-2026-03-13`) is an advisory token total that becomes part of the prompt rendered for Claude. This ties it to prompt caching, which reuses stored prompt prefixes. A new budget value does not match cache entries created under the previous value. The same holds for the optional `remaining` field, the remainder carried over from a prior request: a client that decrements it on each follow-up request invalidates any cache prefix that contains it.